The Compliance API Activity Feed endpoint, `https://api.anthropic.com/v1/compliance/activities`, returns an organization's recorded activities in response to a GET request. Two headers accompany the call: `x-api-key`, which carries the key, and `anthropic-version: 2026-10-21`. The key can be a Compliance Access Key or an Admin API key, and in either case it must have the `read:compliance_activities` scope. This cURL command reads the key from an environment variable and requests a page of up to 5,000 activities:

```bash
curl --fail-with-body -sS -G \
  "https://api.anthropic.com/v1/compliance/activities" \
  -H "x-api-key: $ANTHROPIC_COMPLIANCE_ACCESS_KEY" \
  -H "anthropic-version: 2026-10-21" \
  --data-urlencode "limit=5000"
```